**What comes back when I create an external key in the Claude API? Is the ID always `ekey_` something?**

A successful `POST /v1/organizations/external_keys` returns an `ExternalKey` object. Its fields are `type` (the value `"external_key"`), `id`, `attachment`, `created_at`, `updated_at`, `display_name`, `geo`, `provider_config` and `user_profile_id`.

The `id` comes in two formats. One is a tagged ID with the `ekey_` prefix, such as `ekey_01SDCCSbTxrXDpWc1phhtcfK`. On Claude Platform on AWS, it can instead be an AWS KMS key's ARN, so code that runs there shouldn't assume the prefix. Both timestamps use date-time format, and `display_name` and `user_profile_id` can each be null.